Six weeks after an order is planned, nobody can tell an owner's seasonal guess from a computed figure unless it was labeled, and the label is what allows recalibration next quarter. So when less than a year of history exists, the buy list records that a line was sized at a multiple of current velocity per the owner's estimate, not from history. That multiple comes from one question Claude asks after saying how much history it has; absent an answer, planning uses the current rate and adjusts as it moves. The procedure belongs to inventory-planner, a skill in Anthropic's Small Business plugin.